**Drafting emails and working on automations from Claude**

Drafting an email in Customer.io Design Studio is one task that a Claude marketplace plugin covers, according to its listing. Building and analyzing three kinds of things in Customer.io Journeys is another: automations, segments and profiles. The plugin whose listing describes these abilities is called Customer.io, and it links Claude to the product of the same name.